`/legal-clinic:build-guide` has a limited scope within the legal-clinic plugin of Anthropic's claude-for-legal repository. Each guide it writes covers one practice area, so the skill does not configure the plugin globally. Plugin-wide settings, namely supervision style, jurisdiction and practice areas, are handled by a different command:

```
/legal-clinic:cold-start-interview
```

The skill does not author student work product either. What it writes is configuration for the supervising attorney, not a draft intended for a client.